SDK middleware lets code of your own run at two points in a Claude SDK call: before the request is sent and after the response arrives. Client-side fallback (beta) is built this way. It's a ready-made piece of middleware that retries refused Messages API requests on your listed models. In Python, you pass it in the client's `middleware` list, and it handles calls to the beta Messages methods.

```python
from anthropic import Anthropic, BetaRefusalFallbackMiddleware

client = Anthropic(
    middleware=[
        BetaRefusalFallbackMiddleware([{"model": "claude-opus-4-8"}]),
    ],
)
```